**Where `"direct"` and the `code_execution_` values belong**

The string `"direct"` and three dated code execution strings, `"code_execution_20250825"`, `"code_execution_20260120"` and `"code_execution_20260521"`, form the accepted set for one field on beta Messages API tool definitions. Tools such as `web_fetch_20250910` and `bash_20241022` have it, and it may be left out entirely.

```json
{"type": "web_fetch_20250910", "name": "web_fetch", "allowed_callers": ["code_execution_20260120"]}
```

The field that takes these values, always as an array, is `allowed_callers`.